# Questions and answers: the Get Review Item endpoint

**What does it do?**
`GET /v1/compliance/review/items/{item_id}` belongs to the Compliance API in the beta part of the Claude API. It gives you one message that Anthropic flagged for your organization's review, request and response included.

**Which scope does my Compliance Access Key need?**
It needs `read:compliance_review_items`. Keys of a parent organization, and keys of an organization beneath a parent, may use `read:compliance_user_data` or `read:org_audit` as an alternative.

**What comes back?**
A `BetaComplianceReviewItem`, whose `type` is fixed at `compliance_review_item`. The remaining fields are `actor`, `content_expires_at`, `created_at`, `details`, `item_id`, `organization_id`, `read_reason`, `user_profile_id` and `workspace_id`.

**What do the time and ownership fields mean for a message?**
`created_at` records when the call reached Anthropic, and `organization_id` is the UUID of the sending organization. `user_profile_id` holds a `uprof_...` ID or null if none was recorded. `workspace_id` holds a `wrkspc_...` ID or null if the item has no workspace attribution.

**How do I know why my organization is allowed to read it?**
Look at `read_reason`. A `type` of `safeguards_review` says Anthropic flagged the item for your organization to review. Other types may appear later.

**The actor is a `user_actor`, but `email_address` is null. Is something wrong?**
Not necessarily. The address is set only when the user is a current member of an organization that your API key can read. The `user_id` (`user_...`) still identifies the user, who is the signed-in sender, the user linked to the sending API key, or the creator of a key in a Claude Code Workspace.